**Q: Some cells in my S&P Global tear sheet table line up on the right and others on the left. How does the skill decide?**

`createTable` in the tear-sheet skill right-aligns a body cell only when two conditions hold: the cell is outside the first column, and it passes the `isNumeric` helper. All other cells are left-aligned. The helper removes commas, dollar signs, percent signs and parentheses, then checks that the remainder is non-empty and a number. A value such as "4,916" or "(2.3%)" passes, while any first-column cell stays left even if it holds a number.

```javascript
function isNumeric(val) {
  if (typeof val !== "string") return false;
  const cleaned = val.replace(/[,$%()]/g, "").trim();
  return cleaned !== "" && !isNaN(cleaned);
}

const align = colIdx > 0 && isNumeric(cell)
  ? AlignmentType.RIGHT
  : AlignmentType.LEFT;
```